Exam scores for a whole school year need averaging, comparing and exporting, and a gradebook app's developer has started pricing out an isolated machine on which to run whatever scripts Claude writes.

The code execution tool removes that chore. It runs Python and Bash code in a sandboxed container, where Claude can analyze data and generate files. It is a server tool: the work happens on Anthropic's infrastructure, the gradebook needs no handler code, and results appear directly, unless Claude calls it in the same group of parallel tool calls as one of the app's own client tools. Server tools can bring usage-based charges beyond token costs.

The bash tool is a different thing. It also runs shell commands, but it is a client tool, so the developer's application would have to execute every call and return each `tool_result`.